# Questions and answers on Canopy's acceptance scenarios

**Where are the scenarios defined?**
They are in the `final_integration_test` block of `prompts/canopy/BUILD_PLAN.md`, which specifies Canopy, a JIRA-like project management app. The file belongs to anthropics/riv2025-long-horizon-coding-agent-demo, a GitHub repository built for the AWS re:Invent 2025 demo and since archived without further maintenance.

**How many are there, and what form do they take?**
There are 12 numbered end-to-end scenarios. Each lists user actions and "Verify" checks, using invented sample projects and issues such as the story "Implement checkout flow".

**Does finishing every sub-task close the parent story?**
No. Scenario 6 expects the story's progress count to go from 0/3 to 1/3 and finally 3/3, while the story stays in its original status. Sub-tasks also carry issue keys of their own.

**What must the reports show after a sprint is completed?**
Scenario 9 requires ideal versus actual lines on the Burndown Chart, each completed sprint in the Velocity Chart's history, and completed issues plus commitment versus completion stats in the Sprint Report. The dashboard's recent activity must include the sprint completion.

**Which shortcuts does scenario 10 test?**

| Key | Required result |
|---|---|
| ? | Opens the shortcuts reference |
| Escape | Closes the modal or panel |
| C | Creates an issue |
| Cmd+Enter | Submits the issue |
| G then B | Goes to the Board |
| Arrow keys | Move between cards |
| Enter | Opens issue detail |
| M | Assigns the issue to the current user |
| / | Focuses the filter input |
| Cmd+[ | Collapses or expands the sidebar |